To make the work-product header on plugin outputs depend on the user's role, the `## Outputs` section of the practice profile CLAUDE.md is updated during setup. In the same step, sections titled `## Who's using this` and `## Available integrations` are placed directly below `## Who we are`. This write-up follows the first questions about who uses the plugin and which connectors it has, and it is done by the cold-start-interview skill of the privacy-legal plugin in Anthropic's claude-for-legal repository.